**I keep typing the same requests to PR Steward. Can it remember them?**

*Every pull request, I repeat myself about commit size and about answering reviewers on my own.*

Save them once in your settings. PR Steward, the agent that works on GitHub pull requests you open, then gets the same instructions on each of them. Go to **PR Steward** in **Settings > Code** on claude.ai, click **Edit** beside **Instructions for Steward**, type your text, and click **Save changes**. The limit is 1,000 characters. For your two requests:

```text
Keep commits small.
Don't reply to reviewers for me.
```

If there's no **Edit** button, check your selected option. The button is hidden while **Off** is selected, and choosing another option shows it.